During review of a podcast-transcript research tool, two developers disagree about the route that receives notifications from Claude Managed Agents. One wrote it to reply `204` with an empty body, and the other believes that only `200` will tell Anthropic the message arrived.

Both codes work. A Managed Agents webhook is a signed POST from Anthropic to the application's HTTPS endpoint, and the endpoint acknowledges the delivery by returning any 2xx HTTP status code. The existing reply can stay as it is.

The same reply suits an event that the tool has already processed. In this Python fragment from a Flask route, `event` comes from the SDK's `client.beta.webhooks.unwrap()` and `seen_event_ids` is the application's own record of handled events:

```python
if event.id in seen_event_ids:
    return "", 204
seen_event_ids.add(event.id)
```

A repeated event is skipped here, and the `204` still acknowledges that delivery.